A community radio station got its playlist-blurb writer talking to Claude from Azure last month. Now a volunteer is adding a second service that drafts pledge-drive scripts, and he asks whether every directory step has to be repeated.

One step does not. In Workload Identity Federation with Microsoft Entra ID, where an Entra token is exchanged for a Claude API access token, the setup begins by registering the token audience: a single app registration, with a service principal, that represents the Claude API in the tenant. It is created once, and every workload in that tenant requests tokens for it, so the new service uses the existing registration.

The step comes first because Entra only issues a token when the requested audience exists in the tenant. Until the registration and service principal are there, all token requests fail with a "resource not found in tenant" error.